**Are the two Python streaming styles for Claude interchangeable?**

*A teammate says `messages.create(stream=True)` and `messages.stream()` are two spellings of the same thing, so we can pick whichever looks nicer. Our relay service only forwards events onward. Does the choice matter?*

They differ, and your relay is the case where the lower-level one fits. In the Anthropic Python SDK, `messages.stream()` is the recommended helper: it accumulates state and exposes `text_stream` and `get_final_message()`. Calling `messages.create()` with `stream=True` gives only the raw event iterator, with lower memory use.

Choose `messages.create(stream=True)` when raw events are all you need and you want that lower memory use. The trade-off is that the final message is not accumulated for you. Any part of your code that needs the complete Claude API response is better served by `messages.stream()`.